Effort is a Claude Platform lever that trades cost for intelligence, and the quality lost by lowering it depends on the model. On Anthropic's internal defect-search benchmark on Claude Managed Agents, Claude Opus 5.5 alone dropped from mean F1 0.827 at `medium` to 0.489 at `low`, as cost per run went from $200 to $38. Its step from `high` to `medium` was milder: 2.3 points lower for 15% less. Claude Fable 5.2 alone lost only 4.3 points going from `high` to `low`, for 37% less.